Fourteen tools appear on the Claude marketplace page for iManage Work. Ten begin with `get_`: `get_container_children`, `get_document_profile`, `get_document_versions`, `get_libraries`, `get_recent_documents`, `get_recent_workspaces`, `get_rows_from_csv_document`, `get_user_information`, `get_workspace_profile` and `get_workspace_templates`. Two are named for searching, `search` and `search_workspaces`, and the remaining pair is `download_document` and `fetch`. All of them belong to the iManage Work Connector for MCP, the link between Claude and governed iManage content.